A freelance web developer named Tobias pays for Claude Max and uses Claude Code with it. He has taken a job away from programming and hoped to close his Claude account this afternoon. That cannot happen today, because an account with a paid Pro or Max subscription is deleted only after the subscription has ended.

The order matters. Tobias first cancels the Max subscription from his Billing settings. He then waits until the end of his current subscription period. Once the subscription has lapsed, he proceeds with deletion: he clicks his initials or name in the lower left corner, opens "Settings," selects "Account," clicks "Delete Account" and follows the prompts. A Claude Pro subscriber goes through the same cancel, wait and delete sequence. Deletion is permanent, so Tobias can use the waiting period to export any data he wants to keep.